**Someone asked which version of the Claude Python SDK my script runs on, and I don't remember what I installed. What's the one-liner?**

Print the package's `__version__` attribute:

```python
import anthropic

print(anthropic.__version__)
```

`anthropic.__version__` holds the version of the Anthropic Python SDK that the running process is using, so the output describes the code actually executing and doesn't depend on your memory of an install command. Run it in the same Python environment as your script. The value is the SDK's version, which is a different thing from the Claude API version. The two are linked through the major number, though: SDK 2.0.0, for instance, is the first release to use API version `2026-10-21`.